Python's `client.organization.plugins.create(...)`, from the Anthropic SDK, uploads a new plugin through the Plugins API (Claude Enterprise organizations only). Its `files` argument takes an open archive or `(filename, file)` tuples. The archive form looks like this:

```python
client = anthropic.Anthropic()

with open("dist/sales-toolkit.zip", "rb") as archive:
    plugin = client.organization.plugins.create(
        files=[archive],
        release_notes="First release",
    )
```

For loose files, pass tuples, for example `files=[(".claude-plugin/plugin.json", manifest), ("skills/account-research/SKILL.md", skill_md)]`, optionally with `marketplace_id`. The tuple is necessary there because a bare file object is sent under its base name only, which drops its path within the plugin.